**Q: We keep a product glossary in a memory store for our Claude Managed Agents sessions. The agent only looks terms up. What access setting fits?**

Use `read_only`. It's the right mode for reference material, shared lookups and any other store the agent has no need to modify. You have to ask for it, since Claude Managed Agents memory stores (beta) default to `read_write`. In Python:

```python
session = client.beta.sessions.create(
    agent=agent.id,
    environment_id=environment.id,
    resources=[
        {
            "type": "memory_store",
            "memory_store_id": store.id,
            "access": "read_only",
        }
    ],
)
```

The store appears to the agent as a directory mounted in its sandbox, and the access mode is enforced by the filesystem: a write to a `read_only` mount is rejected. On Amazon Bedrock, the agent reaches stores through service-run memory tools instead of a mounted directory.